Prompting and evaluating Claude for everything a support chatbot does requires knowing each job involved, and writing test cases requires knowing the span of interactions to cover. One customer conversation can involve answering questions, retrieving information, and acting on requests. Mapping where a conversation might turn, depending on user requests, can be done as a flowchart. Anthropic's customer support agent guide places this work before any building and calls it breaking the interaction into unique tasks.